**`claude_skill_served_version_updated`**

`claude_skill_served_version_updated` is a Compliance API activity type that records an update to a skill's served version, meaning the version that members get. Three events produce it: an administrator or the owner chose a version, a saved version became the served version, or an accepted library submission was published into the skill. A new version that is served as soon as it is saved may appear only as `claude_skill_version_created`. For a skill that works as a plugin, the feed records `claude_plugin_served_version_updated` instead.